An IT administrator at a university press manages laptops for editors scattered across several cities. When the security team proposes screening prompts before they get to Claude, he expects weeks of pushing software to every machine and chasing the ones that are offline.

With inference hooks in Claude Enterprise, that work does not arise. An inference hook sends each governed prompt to an AI security server and waits for an allow or deny verdict before inference starts. The hook itself runs on Anthropic's servers, so there is nothing to install on anyone's device. For the same reason, it applies across supported Claude products. The part that the press has to provide is the AI security server that issues the verdicts, which the press or its security vendor runs.